**Q: Claude showed me a cost limit before my `/eval-builder` run, so that's the most this whole exercise can use, right?**

No, don't treat that figure as a cap on your total. With Claude Code's `/eval-builder` (public beta, Claude subscription required), two activities count toward your usage: building the test set of past pull requests, and running the eval in which `/code-review` reviews them.

Before each run, Claude shows you two things, the number of reviews and the run's cost limit. Your total can be higher than that limit. The review count depends on the size of your set, because by default each pull request is reviewed three times at `high` effort.